Visualize, Quiz me, and Knowledge checks are three study features in Claude Academy. Visualize turns a passage in a lesson into a diagram. Quiz me tests the user on a passage in a lesson. Knowledge checks let the user chat with Claude and get feedback on their understanding. For Team and Enterprise organizations, the features are open to signed-in users with an eligible seat when the Claude in Academy setting is on.